An equipment repair tool pulls service manuals from a Model Context Protocol (MCP) server, where each manual is a resource. The developer, working in Python with her own MCP client connection, wants to upload a manual as a file instead of placing it in a message. Her workaround is a function that unpacks the resource and repackages it herself.

Among the Anthropic SDK's client-side MCP helpers, `mcp_resource_to_file(resource)` converts an MCP resource to a file object for upload. She imports it from `anthropic.lib.tools.mcp` and deletes her function. Had she wanted a content block for a message, the sibling helper `mcp_resource_to_content` would apply.

Equivalents of the file helper exist in other SDK languages:

- TypeScript: `mcpResourceToFile(resource)`
- C#: `BetaMcp.ResourceToFile(resource)`
- Go: `mcp.ResourceToFile(resource)`
- Java: `BetaMcp.mcpResourceFiles(resource)`
- PHP: `BetaMcp::resourceToFile($resource)`
- Ruby: `Anthropic::Mcp.resource_to_files(resource)`